**Building a security-audit integration for Claude Enterprise. It has to pull plugin archives and user data, and it must never change anything. One key or several?**

One key with `read:org_audit` does it. That scope is read-only and exists for security-audit integrations. It reaches three sets of endpoints: every `GET` endpoint of the Plugins API, the read endpoints of User management, and the read endpoints of the Compliance API. Archive downloads are included, through `GET /v1/organizations/plugins/{plugin_id}/versions/{version}/content`.

The scope permits no write of any kind. It also excludes marketplace validation, the check on marketplace content before it is connected, which needs `read:plugins` or `write:plugins`. Be aware that the download access extends to files of plugins in members' personal marketplaces.